Two pairings produce a 400 once a system message includes an `output_config` that sets effort: `between_tools` on Claude Sonnet 5.5, and `disabled` on Claude Haiku 5.5. Both errors share a cause, which is that these two models allow message-level effort changes only while thinking is on. A developer who hits either one turns thinking on to keep using per-message `effort`, the beta enabled by `mid-conversation-output-config-2026-07-01`.